# Audio callbacks compared: Zoom Video SDK for Windows

The `IZoomVideoSDKDelegate` callback interface in the Zoom Video SDK for Windows reports on sound in four ways, according to the delegate reference in the Zoom plugin of anthropics/knowledge-work-plugins.

**State.** `onUserAudioStatusChanged` fires on mute and unmute, and `onUserActiveAudioChanged` fires when the active speaker changes. `onHostAskUnmute()` takes no arguments and fires when the host asks the user to unmute. `onAudioLevelChanged(unsigned int level, bool bAudioSharing, IZoomVideoSDKUser* pUser)` gives a level in the range 0-9.

**Raw audio.** Three callbacks deliver `AudioRawData*`, and only one of them identifies a user.

| Callback | Audio delivered | Also passes a user? |
|---|---|---|
| `onMixedAudioRawDataReceived` | Mixed audio from all participants | No |
| `onOneWayAudioRawDataReceived` | Audio from a specific user | Yes, `IZoomVideoSDKUser*` |
| `onSharedAudioRawDataReceived` | Shared audio | No |

**Devices.** `onMicSpeakerVolumeChanged`, `onAudioDeviceStatusChanged`, `onTestMicStatusChanged` and `onSelectedAudioDeviceChanged` concern microphone and speaker volume, device status, the test mic and the selected device. `onCameraListChanged` belongs to the same device group. File transfer (`onSendFileStatus`, `onReceiveFileStatus`), phone events (`onInviteByPhoneStatus`, `onCalloutJoinSuccess`), CRC devices (`onCallCRCDeviceStatusChanged`) and multi-camera streams (`onMultiCameraStreamStatusChanged`, which passes an `IZoomVideoSDKRawDataPipe*`) sit in groups of their own.

**Live transcription.** `onLiveTranscriptionMsgInfoReceived` and `onOriginalLanguageMsgReceived` both pass an `ILiveTranscriptionMessageInfo*`, the first for a transcription message and the second for an original language message. `onLiveTranscriptionStatus` tracks transcription status, `onSpokenLanguageChanged` tracks the spoken language, and `onLiveTranscriptionMsgError` passes the spoken and transcript languages on an error.